**Order of the closing chat reply: portfolio-rebalance-review**

In Anthropic's Claude for Financial Advisors plugin, the portfolio-rebalance-review skill sets a sequence for the chat message that follows the written markdown review.

1. **Executive Summary.** Under the skill's Summary-First Convention, the reply begins with the very sentences that open the file. A paraphrase or a second version written for chat is ruled out, and the tables remain in the file.

2. **Write report.** Claude then names, unprompted, what the run created in a connected system: one saved portfolio, plus a second only where the advisor asked for the current-against-proposed comparison. Each gets one line in the advisor's language, with its name so it can be found later, because the plugin has no tool that deletes it. Only writes that happened are listed, and the report is never softened into asking whether that was alright.

3. **Two to four directions to go deeper.** When the run can deliver them, the candidates are three further reads on the portfolio built by Step 2b, the analytics step (thematic and factor exposure, concentration and flagged issues, and a wealth projection); an alternative approach drafted beside the existing plan, either contributions only or a rebalance to the band edge rather than to target; and a comparison of current against proposed in Advisor Center. If the advisor's ask was meeting-shaped, /pre-meeting joins the list.

4. **Export question.** Claude asks whether the advisor wants the draft plan in Excel and/or the rationale memo in Word/PDF. On an analysis-only pass, which wrote neither, the offer is the drift analysis in Word/PDF. None of these formats is produced unless the advisor asks.

Items 3 and 4 form the closing pair of the reply, and nothing is placed between them.